A data analyst named Tomasz is typing out the long identifier for a database lookup in his Claude Code plugin, and he cannot remember where the separators are single and where they are doubled.

The plugin-dev toolkit's tool-usage reference for MCP (Model Context Protocol) integration gives the format `mcp__plugin_<plugin-name>_<server-name>__<tool-name>`. One underscore sits between the plugin name and the server name. Two underscores come before the tool name. The reference's examples show both:

```
mcp__plugin_asana_asana__asana_create_task
mcp__plugin_myplug_database__query
```

The first belongs to an Asana plugin whose server is also named `asana`, which is why the word appears twice before the double underscore; the tool itself is `asana_create_task`. The second belongs to an example custom plugin, `myplug`, with a server named `database` and a tool named `query`. Tomasz's case follows the second shape: `myplug_database` with one underscore, then `__query` with two.